Tobias inherited admin duties from a coworker who left a one-line handoff note: "GitLab is hooked up to Claude." Before telling the data science team to rely on it, he wants to see for himself that a credential was saved and which channels it covers.

Claude Tag's admin settings show both. Tobias opens **Organization settings > Claude Tag** and, under **Claude's access**, selects the **Claude's connectors** tab. GitLab should appear there. The GitLab connector works by holding a GitLab access token, typically the personal access token of an account created only for Claude. On GitLab's page, the **Access from** table should list that token, and **Used at** shows where it applies. With GitLab on the tab and the token in the table, Tobias can compare the places under **Used at** with the channels that the data science team uses.